**Q: For a chat UI backed by Claude on Vertex AI, should I go with `stream=True` on `messages.create` or with `messages.stream()`? Python SDK.**

For displaying replies, `client.messages.stream()` is the simpler choice. Passing `stream=True` to `client.messages.create` gives you the raw events, including markers such as MessageStart and ContentBlockStop, and you have to parse them to reach the text. The `stream.text_stream` iterator automatically filters out everything except the actual text content, which is usually what you need for showing responses to users:

```python
with client.messages.stream(
    model=model,
    max_tokens=1000,
    messages=messages
) as stream:
    for text in stream.text_stream:
        print(text, end="")
```

Here `client`, `model` and `messages` are your SDK client, model name and conversation list. Because the filter leaves only text, use `stream=True` when you want to look at the events themselves.